**Code review flagged this line in our Claude Sonnet 5 migration branch. It gives us a fixed reasoning allowance, so what's wrong with it?**

```text
thinking: {type: "enabled", budget_tokens: N}
```

Your reviewer is right: Claude Sonnet 5 rejects that setting, and the Claude API answers the request with a 400 error. The line turns on manual extended thinking, where you pick the thinking budget yourself. That mode was deprecated on Claude Sonnet 4.6 and has been removed on Claude Sonnet 5.

Delete it and move to adaptive thinking, which Claude Sonnet 5 runs by default when a request has no `thinking` field. To control depth, set the effort parameter, which trades intelligence against token spend, to `low`, `medium`, `high`, `xhigh` or `max`.